Firmware for a smart thermostat is verified on a physical bench in the company's lab. An agent requests a bench run, the lab's Java service performs it, and the outcome has to get back to the agent.

Claude Managed Agents handles this with a custom tool result event. The request arrives as an `agent.custom_tool_use` event; check its `evaluated_permission` before acting, confirming an `ask` ahead of the run and never running or answering a `deny`. Then send the outcome with the Java SDK:

```java
import com.anthropic.models.beta.sessions.events.BetaManagedAgentsUserCustomToolResultEventParams;
import com.anthropic.models.beta.sessions.events.EventSendParams;

client.beta().sessions().events().send(session.id(), EventSendParams.builder()
    .addEvent(BetaManagedAgentsUserCustomToolResultEventParams.builder()
        .customToolUseId("sevt_abc123")
        .addTextContent("All 42 tests passed.")
        .build())
    .build());
```

`customToolUseId` takes the id of the requesting event, and `addTextContent` carries the text of the result.